**When a Claude Code plugin with a fixed-choice setting fails to load**

If a plugin stops loading after one of its prompted settings was limited to a list of choices, check that setting's `options` array in `userConfig`. Three conditions must hold. The field has type `string` and is neither `multiple` nor `sensitive`. Each choice is a plain label between 1 and 64 characters long. Finally, `default` names one of the choices, or else `required: true` forces the user to select one. The shell command `claude plugin validate` reports whatever else is rejected. Claude Code versions before v2.1.271 can't load a plugin that uses `options` at all.